**Is every model in `fallbacks` sure to be tried?**

Not when the request is on a message thread. In that setting the Claude API might pass over a fallback model, so an application can't count on each listed model receiving the refused request. A developer who expected a particular model to take over should keep the thread in mind as a possible reason that it didn't. The caveat is part of server-side fallback, the beta feature enabled with `server-side-fallback-2026-07-01`.